**I created the runner. Now what?**

*TypeScript. I called `toolRunner` with my browser driver and got an object back. Do I still write my own while loop around Claude's calls?*

No hand-written loop is needed. The SDK tool runner can run the agentic loop for the browser toolset, a beta class in Anthropic's Python and TypeScript SDKs. Create it with `model`, `max_tokens`, `tools` and `messages`, then iterate over it. Below, `client` is your `Anthropic` client and `browser` is your driver instance:

```typescript
const runner = client.beta.messages.toolRunner({
  model: "claude-opus-5-6",
  max_tokens: 1024,
  tools: [browser],
  messages: [{ role: "user", content: "Open example.com and list its links." }]
});
for await (const message of runner) {
  console.log(message);
}
```

Python uses `client.beta.messages.tool_runner(...)` and `for message in runner:`. Close the driver yourself afterward, since the runner never does.